Chiara is adding a request template to her team's shared HTTP client collection so that anyone can remove a single skill revision. The template has a headers tab, and she wants to list the Anthropic-specific headers the call understands and mark which are mandatory.

The call is Delete Skill Version in the Claude API's beta reference, `DELETE /v1/skills/{skill_id}/versions/{version}`. It lists three headers, and each is optional:

- `anthropic-version`, a string; the curl example sends `2026-10-21`.
- `anthropic-beta`, an array of `AnthropicBeta` values.
- `anthropic-workspace-id`, a string.

Chiara marks all three as optional and adds a note beside the beta one: a request carrying the `skills-2025-10-02` beta header identifies the version by Unix epoch timestamp rather than by version ID. She handles credentials separately, with an `Authorization: Bearer` header holding the API key.